Nadia has called every tool on her Python MCP server in the MCP Inspector. Her last step before handing the server to colleagues who use a recent release of Claude Code is to connect the same way Claude Code does.

Recent releases of Claude Code ask for the 2026-07-28 version of MCP and use it if the server supports it, while the Inspector defaults to 2025-11-25. The Inspector calls the 2026-07-28 version "modern", and Nadia selects it by adding `--protocol-era modern` to the command that starts the Inspector:

```bash
npx @modelcontextprotocol/inspector --protocol-era modern python path/to/server.py
```

The flag also works in command-line mode, where it goes after `--cli`. She repeats her earlier tool calls and compares the results from the two versions.